Before deploying the Helm chart to a second cluster for an existing Claude Enterprise MCP tunnel, think ahead to the day its certificate authority (CA) gets replaced. A replacement needs free room, and the tunnel has space for only two CAs. Installs that use a setup token take up that space one CA at a time. The recommended way to keep room available is to have the clusters share your own CA.